**`client.with_options(max_retries=100)` covers replies, not the opening message (Python)**

`client.with_options(max_retries=100)` appears in a single helper of the Python reference client for Claude Managed Agents async tools. Every `user.tool_confirmation` and `user.custom_tool_result` passes through that helper, since a call without an answer keeps waiting. The `user.message` that opens the turn doesn't use it and goes out through an ordinary `client.beta.sessions.events.send` call.

```python
def send(reply) -> None:
    client.with_options(max_retries=100).beta.sessions.events.send(session.id, events=[reply])

# opening message
client.beta.sessions.events.send(session.id, events=[message])
```